In the Binder Gauntlet PD-L1 back-test from Anthropic's life-sciences repository, a binder counts as "recognised" only in the sense that the structure predictors output a confident interface. The authors did not compare the predicted avelumab, BMS-936559 or DBL2_02 complexes with their deposited structures, PDB 5GRJ, 5GGT or 7XAD. The back-tests page notes that a DockQ calculation would say whether the confident poses are the right ones.